A small furniture exporter in Porto receives a long supplier contract written in a language nobody in the office reads. The owner already uses Claude for everyday work and wonders whether the whole file can be translated without leaving the conversation, along with the short emails that came with it.

The DeepL plugin, listed in the Claude marketplace at claude.com/marketplace/plugins/deepl, is meant for this. It translates both text and entire documents across 100+ languages from within a Claude chat, so it handles the contract as well as the emails. The listing says that DeepL "brings high-accuracy translation into Claude," which is the listing's own description of the quality. To get started, the owner opens the marketplace page for the DeepL plugin and uses its "Add to Claude" link, which opens in a new tab.